**Worked example: a Bedrock-format gateway for self-hosted Claude Managed Agents on Kubernetes**

A team runs a model gateway that accepts Amazon Bedrock's InvokeModel format and expects one long-lived key in the `x-api-key` header. Their server settings file contains:

```yaml
inference:
  provider: gateway
  gateway:
    url: "https://llm-gateway.example.com/v1/model/{model}/invoke"
    format: bedrock-invoke
    # Quote every model_map value.
    model_map:
      claude-opus-5-6: "us.anthropic.claude-opus-5-6"
      claude-sonnet-5: "us.anthropic.claude-sonnet-5"
  credentials:
    supplier: env
    env: { var: LLM_GATEWAY_KEY }
    send_as: { header: x-api-key }
```

The `url` gives the gateway's model route, and `{model}` shows where the model ID is placed. For `bedrock-invoke`, the address must use `https://` and finish with `/invoke`.

When an agent names `claude-sonnet-5`, `model_map` supplies `us.anthropic.claude-sonnet-5` as the ID for the gateway. An agent that names a third model is refused, since only two entries exist.

The key itself never appears in the file. `supplier: env` reads it from an environment variable, and `env` names that variable. `send_as` selects the header that carries the key. Had the team omitted it, the server would send `Authorization: Bearer <key>`.

Before running `helm install` or `helm upgrade`, the team stores the key as `LLM_GATEWAY_KEY` in the `cma-server-upstream` Secret, and the server chart then passes that variable to the servers. The order matters because a new server pod won't start while the Secret lacks the key. Valid names consist of capital letters, digits and underscores, and the chart rejects one that it or the server already uses, such as `HTTPS_PROXY`. With `earlierNames: true` in the server values file, the Secret has a different name.